No matter which reasoning hint she attaches to a request, the developer of a Mac subtitle editor sees it ignored. A search of the project turns up this line:

```swift
ClaudeLanguageModel(name: .opus5_5, auth: auth, fixedEffort: .xhigh)
```

That explains it. In Claude for Foundation Models, the beta Swift package for Apple's Foundation Models framework on the OS 27 betas, `fixedEffort:` pins a Claude effort level for every request and takes precedence over the framework's per-request reasoning hints. Here every call to Claude Opus 5.5 goes out at `xhigh`.

To let individual requests choose, she removes `fixedEffort:` so the hints are no longer overridden. One more case is worth knowing: when no effort is sent at all, the Claude API uses the model's default level. That default differs by model, so she shouldn't assume it stays the same after changing `name:`. Any level she sets must be one the model accepts.